Digits below the millisecond are cut off when an Anthropic Compliance API Security posture activity's RFC 3339 `created_at` becomes a whole number of milliseconds since the Unix epoch: `2026-11-12T15:04:32.517208Z` turns into `1794495872517`. In Open Cybersecurity Schema Framework (OCSF) 1.6.0, that truncated number is `time`. The full string survives unchanged in `metadata.original_time`. A third value, the moment you stored the activity (`stored_at`) expressed in epoch milliseconds, goes to `metadata.logged_time`.